**Q: Upgraded to Claude Sonnet 5.6 and my request with `tool_choice: {"type": "any"}` now fails with a 400. Which models do this?**

Claude Sonnet 5.6 rejects forced tool use on the Claude API, meaning `tool_choice` values `{"type": "any"}` and `{"type": "tool", "name": ...}`. The 400 carries this message:

```
tool_choice: type "tool" and "any" are not supported for this model.
```

Eight models behave this way:

- Claude Fable 5.2 and Claude Fable 5.1
- Claude Mythos 5.2 and Claude Mythos 5.1
- Claude Opus 5.6 and Claude Opus 5.5
- Claude Sonnet 5.6 and Claude Sonnet 5.5

Switch to `{"type": "auto"}`, state in the prompt which tool to use, and verify that a call was made. If the forced call only extracted JSON, use structured outputs (`output_config.format`).